**Troubleshooting the anthropics/healthcare fraud-detection skill**

The fraud-detection skill screens Medicare and Medicaid claims and produces investigation referrals. Several points in a run depend on the environment, and each has a specific remedy.

*The reference fetch reports "Could not resolve host" for cms.gov or oig.hhs.gov.* Fetching the public reference data needs real network egress. This error means the command sandbox is blocking the connection; run the fetch again with the sandbox disabled.

*A tool is missing during the fetch.* Both `unzip` and `pdftotext` must be on PATH. `pdftotext` comes from poppler, which installs with `brew install poppler`.

*A script can't find the current run.* Every script honors `FRAUD_OUT_DIR`, which points to the run's own directory, `$CLAUDE_HEALTHCARE_DATA/fraud-detection/out/run-$(date +%Y%m%d-%H%M)`. The minute stamp keeps prior runs preserved beside the new one. The variable does not persist across separate Bash calls, so each shell block that needs it must re-export it to the same absolute path.

*The workflow finished, but the adjudicated and final referral files don't exist.* The investigation workflow runs in a sandbox with no filesystem. The skill tells Claude to save its return JSON verbatim to `$FRAUD_OUT_DIR/workflow-result.json` using the Write tool, because the output can be 50KB+ and should not go through a Bash heredoc. A required script then follows:

```bash
export FRAUD_OUT_DIR="<abs path of the run directory>"
node "${CLAUDE_PLUGIN_ROOT}/skills/fraud-detection/scripts/apply-stages.js"
```

It produces `referrals.adjudicated.json` and `referrals.final.json`, along with `referrals.json`, the canonical file that equals final. It also writes the renderer sidecars `source-excerpts.json` and `providers.json`.